During code review of a museum's audio-guide script generator, a colleague asks which call should come first after a dropped connection: catching up on what was missed, or listening for new events.

For Claude Managed Agents, the lossless order has three steps. The client opens the stream, which then stays open and buffers server-side. It reads the history next. Only after that does it tail the live stream. In TypeScript:

```ts
const stream = await client.beta.sessions.events.stream(session.id)

for await (const event of client.beta.sessions.events.list(session.id)) {
  // history pass: record IDs and handle events
}

for await (const event of stream) {
  // live pass: dedupe on event ID
}
```

Opening the stream and consuming it are separate actions. Because it is already buffering, events emitted during the history read are waiting when the live pass starts. Overlap between the two passes is handled by deduping on `event.id`.